**Why did some of my teammates' connector reviews never go through?**

*Q: I'm taking over our Claude connector from a colleague. She said review requests for the Continue with Claude sign-up sometimes "die" but didn't explain. What causes that?*

A: She likely meant one of two cases. Sign-up from your connector, the Sign in with Claude beta feature that offers **Continue with Claude** to people adding your connector, can have its review request stopped or canceled when:

1. A change to the OAuth app starts a review of the app. This cancels the open connector request, so request it again after the app's review ends.
2. The Claude Console organization has a data setting such as zero data retention, HIPAA readiness, or a customer-managed encryption key. Console submission is unavailable, so contact Anthropic support instead.